Best-seed interface confidence values of 0.44, 0.42 and 0.33 on presumed non-binders of PD-L1 made Protenix the noisiest structure predictor on negatives when read alone. Averaging it with the fast and full ESMFold2 configurations is what produced the clean separation of negatives; no one program earns that credit. Antibody format by itself did not create false positives either, since the two antibody-format negatives came in at 0.01 and 0.15 on the mean ipSAE, in line with the rest. Both findings are reported in the Binder Gauntlet back-tests, the file `binder-gauntlet/backtests.md` in Anthropic's life-sciences repository.